Henrik writes desktop software on a Windows PC. A colleague who uses Linux sent him a command for a full-screen security scan, and he asks whether it works unchanged on his machine.

It needs one change. On Linux, the Claude Security plugin for Claude Code is started with `claude-security --tui --provider <provider>`. On Windows, `--no-sandbox` goes in place of `--provider`:

```
claude-security --tui --no-sandbox
```

The flag's name describes a real risk. On Windows the scan has no sandbox, and its agents run commands with Henrik's own access. For that reason the plugin's TUI.md puts a warning ahead of the start steps and tells users to read the trust model in SECURITY.md first. Henrik should read it before he types the command.